# How to get Claude Code's Remote Control past its startup checks

Remote Control is launched with `claude remote-control` and starts Claude Code sessions. Several checks can stop it or a session it starts. Work through these steps before and after launch.

1. **Leave out the sandbox flags.** The command accepts neither `--sandbox` nor `--no-sandbox`. Passing one produces `--sandbox is not supported by claude remote-control` or `--no-sandbox is not supported by claude remote-control`.

2. **Look at what you typed before the subcommand.** A flag can sit ahead of `remote-control`, in this shape:

   ```
   claude <flag> remote-control
   ```

   Claude Code may then print `` `<flag>` before `remote-control` is not carried over to the sessions Remote Control starts ``. The flag named in that message has no effect on those sessions, so don't count on it there.

3. **Check the workspace.** If you see `Error: Workspace not trusted`, the workspace's trust state is what blocked the start. The same text can appear when running `claude ultrareview`, so note which command printed it.

4. **Check the `--settings` file at launch.** Remote Control can decline to run at all with `Remote Control did not start, because sessions would skip part or all of the --settings file`.

5. **Watch for edits to that file afterward.** Changing the settings file while Remote Control is running can block an individual session: `The settings file <file> has changed since Remote Control started, so this session did not start`.

Steps 4 and 5 differ in reach. The first message means Remote Control itself never started, while the second means it was already running and one session failed to start.